**What a `TelemetryDestinationWorkspace` represents**

`TelemetryDestinationWorkspace` is the Claude API object for a workspace that sits on a telemetry destination's workspace list. Its meaning depends on the mode of that list. Under `include`, the destination covers the workspace named in the object. Under `exclude`, the destination covers every workspace except that one. The Add a Telemetry Destination Workspace endpoint returns an object of this kind.